# Upgrade checklist: behavior to expect after moving to Claude Code 2.1.327

Some changes in version 2.1.327 of Claude Code, Anthropic's terminal coding tool, show up only under particular conditions. This checklist pairs each condition with what to expect when it holds.

- [ ] **Windows with no Git Bash and no `pwsh` on PATH.** Start-up is quicker, because Claude Code checks the standard install locations of PowerShell at once. If another `powershell.exe` sits earlier on PATH, note that the one in System32 now takes precedence over it.

- [ ] **Windows sessions that use the PowerShell tool.** Each command can finish sooner, by up to about half a second.

- [ ] **A model that Claude Code does not recognize.** Long replies are handled better. When a reply is cut at 32,000 output tokens, it continues with a limit of 128,000.

- [ ] **A workflow in the terminal that has hit a usage limit.** Logging in does not restart it. The workflow stays paused until one of two things happens: the earlier login returns, or the user types a prompt.

The first two items are specific to Windows, the third applies to unrecognized models, and the fourth applies to workflows paused in the terminal.